**Claude Tag across channels, workspaces and Slack Connect**

Claude Tag (Claude in Slack) can post into other public channels, and the rules for doing so depend on where you make the request. It cannot post into a channel that belongs to a different workspace. A Slack Connect channel, which is one shared with another company, has its own condition: Claude answers there only if an Owner or a Claude Tag admin has turned it on for that channel, and even then its access is limited.